Someone adding up the cost of a long Claude API session has to include the request that produced each server-side summary, because that request is billed the same way as any other. It can be found under `usage.iterations`. The feature making the call is compaction, which summarizes and then continues. A team choosing between its token-threshold form and its on-demand form should check platform support first, since the docs favor on-demand wherever it is offered.